Choosing the default design system, or sharing one with the whole organization, is reserved on Team and Enterprise plans for an Owner or Primary Owner. After the organization's design system is set up, a person creating a project has no brand files to upload and no settings to adjust. The fonts, colors and components are already there, because each new project in Claude Design, Claude's chat-based design tool, inherits them automatically.